**Linked workspace: the customer is fixed**

A linked workspace in Enterprise Frontier Safeguards (EFS) on Claude Platform is one tied to a particular customer through that customer's user profile. The link is final: you can neither change the customer nor remove them. For that reason, a workspace and its user profile must never be passed on to a different customer. If they are reused, the new customer's safety data is sent to the bucket and key of the first customer.